**Following a script from first write to final check**

Ask an agent in Claude Managed Agents (beta) to write a Python script, run it and verify the output file. Your application can watch each step arrive in real time as streamed events: `agent.tool_use` for tool calls such as `write` and `bash`, and `agent.message` for text. The file and the commands live and execute in the session's sandbox. Had the agent used web search or web fetch, those calls would have run outside the sandbox, and under `limited` networking they would need the relevant hosts in `allowed_hosts` to return anything.